Suppose a Java agent built on Claude's beta tool runner, which runs tools and manages the conversation automatically, behaves oddly and you want to watch the requests and responses it exchanges. An environment variable turns on the SDK's logging in Java, and in Python and TypeScript as well. Four SDKs ignore it: Go, Ruby, C# and PHP. The variable is `ANTHROPIC_LOG`, with `info` as one level and `debug` as the more verbose one.

```bash
export ANTHROPIC_LOG=debug
```